Scrolling through run logs for a robotics motion-script generator, an engineer finds the single cheapest pass of the new Claude API setup and copies its savings into the team update.

That pass is the favorable end of a spread, and it overstates the result. The figure to report from an eval-driven cost search is the mean of fresh runs of the winning configuration. One measured program on a frontier-hard eval shows the size of the gap:

- Against the same model's high effort setting: -50% on the cheapest selection pass, -46% on fresh-run means.
- Against the old-model baseline: -48% on the cheapest selection pass, -43% on fresh-run means.

All four figures were costed from the eval harness's own token ledger. The engineer should rerun the chosen configuration several times, average the cost, and quote that mean with its billing basis. Those percentages describe one program, so the generator needs its own measurement.